An email assistant drafts replies with Claude. It reads incoming mail from strangers and also sees the owner's private notes. The developer would like Claude to open links found in those messages.

The web fetch tool on Claude Platform can retrieve linked webpages and PDFs, but this setup is the one to be wary of. Enabling web fetch where Claude processes untrusted input alongside sensitive data poses data exfiltration risks, meaning that data could leak to an outside party.

There are built-in safeguards. Claude cannot fetch a URL that appears only in its own output, for instance. Residual risk still remains and should be weighed carefully. The tool should be used only in trusted environments or when the data being handled is not sensitive. For this assistant, the developer can leave web fetch disabled, or narrow it with `allowed_domains` to known safe domains.